An early return has a cost when custom tools in a Claude Managed Agents session are executed by the Go SDK. Picture a stream that drops mid-turn and an application loop that simply exits: tool execution ends with it. The session tool runner, created by `client.Beta.Sessions.Events.NewToolRunner`, lasts only as long as the application's event-following function keeps running. That function, `followSession` in the usual pattern, sends the `user.message` and then reconnects as often as needed until the agent's turn has finished.